**Security practices from claude.com's hooks article**

"Claude Code power user customization: How to configure hooks", published on claude.com on December 11, 2025, advises considering the risks before running commands and suggests four practices for hook commands:

- Validate and sanitize inputs from stdin.
- Quote shell variables to prevent injection.
- Use absolute paths for scripts.
- Avoid processing sensitive files such as .env or credentials.